**Q: Summary cards in the TRES vs DeBank report: what numbers do they show?**

A: In the report from the `tres-asset-balance-validation` skill (part of the TRES Finance plugin for Claude Code), the summary cards show how many wallets were checked and how many assets were compared. They also count assets by status: matched, minor, major, missing, untracked and positions. One more figure gives the match rate as a percentage. The statuses follow the report's badges. Match means a delta under 1%, Minor means 1–10%, and Major means over 10%. Missing is an asset in TRES but not found in DeBank, Untracked is an asset in DeBank but not tracked in TRES, and Position is a DeFi position token.